A content coordinator for a telecom help desk wants to tidy the shared collection of reusable material in Zoom Contact Center. Her plan is to browse it by category, copy a few entries as starting points and clear out old ones through a script.

That collection is the asset library, which has a pair of classic OAuth scopes, the named permissions that an app requests. The classic scopes reference in the Zoom plugin for Claude lists `contact_center_asset_library:read:admin` for List assets, Get an asset, List asset categories and Get an asset category.

The companion scope, `contact_center_asset_library:write:admin`, creates, updates and deletes assets and asset categories. It also covers Duplicate an asset and Delete asset items. Browsing calls for the read scope, while copying and clearing out call for the write scope, so her script requests the two together.